**Q: Who do I need to pull in to get Inference hooks configured, and does our plan matter?**

Both the plan and the role matter. Inference hooks, which hold prompts and tool calls for an allow or deny verdict from your AI security server, are offered only to Claude Enterprise organizations. Inside such an organization, the person doing the setup in claude.ai needs the `organization:manage` permission. Two roles carry it: **Owner** and **Primary owner**. Someone with the **Admin** role can't do the configuration, because that role lacks `organization:manage`. Ask an Owner or your Primary owner to handle it.